`FileUploadParams.File` holds the data for a Claude Files API upload in the Anthropic C# SDK (12.41.0 or later, no beta header), and its type is `BinaryContent`. There are two ways to fill it. A `Stream` or a `byte[]` can be assigned directly, because `BinaryContent` implicit-converts from both. Constructing the object by hand is the way to set the file name and the content type:

```csharp
var upload = new FileUploadParams
{
    File = new BinaryContent
    {
        Stream = File.OpenRead("doc.pdf"),
        FileName = "doc.pdf",
        ContentType = new("application/pdf"),
    },
};
```